Finding which of six short documents answers a question can be done by distance in an embedding space. Every document and the question itself are turned into vectors with Voyage AI, and a nearest neighbor search picks the closest document. Asked "When is Apple's conference call scheduled?", this method retrieves the sample document about Apple's conference call, the one that answers it. The Claude Cookbooks embeddings guide uses this exercise as its motivating example of semantic search.